Checks are how risk detection in self-hosted Claude Managed Agents finds risky agent sessions. The first one starts when an administrator turns risk detection on, and after that a check runs daily by default. Only one check runs at a time. Its scope has three bounds: it covers the agents that were selected, it reaches back 28 days, and it skips very large sessions.